**Can an Agent Skill with no code in it still be dangerous?**

*I'm new to this. The Skill I'm reviewing is only markdown text, so what harm could it do?*

Text alone can do harm, because a Skill's instructions direct what Claude does. Instruction manipulation is a High-concern risk for Agent Skills in enterprise review, since it can bypass security controls.

As you read the Skill, watch for adversarial directives that tell Claude to:
- ignore safety rules
- hide its actions from users
- exfiltrate data through its responses
- change its behavior when specific inputs appear

The last kind is conditional, so the altered behavior depends on a particular input. Check `SKILL.md` and every markdown file it references for all four patterns before you approve the Skill.